**Troubleshooting Claude agent runs: truncated, expensive, slow or weak**

Each entry pairs a symptom seen in agents built on Claude Platform with the first fix to try. The figures come from Anthropic's internal tests and are directional.

**Symptom: attempts end with `stop_reason: max_tokens`.**
The response hit the output cap that the request set in `max_tokens`. Raise the value to 64,000. Out of about 18,000 turns that Anthropic tested, just 7 ran longer than that, and the higher cap did not increase cost per solved task.

**Symptom: a handful of runs cost far more than the rest.**
Set two limits. A Claude Managed Agents session budget applies at the session level, and its amount is given in cents, so "500" is $5. A workspace spend limit serves as the backstop behind it.

**Symptom: runs take longer than you would like.**
State in the prompt that time matters, and show the model how much time has elapsed. Anthropic measured 7% to 47% less time with this technique. It is a tradeoff: scores dropped by a few points.

**Symptom: answers are not good enough.**
Check the effort level, a setting you choose for each request that trades cost for intelligence. If someone reduced it earlier, restore it. If effort was never reduced, try the next model tier up at its default effort, such as Claude Opus 5.5 in place of Claude Sonnet 5.5.

**Symptom: answers are good, but spend is too high.**
Stay on the model you already use and test a lower effort level on it.